**From demo to a production setup for a translation agency**

After trying Anthropic's sample project, a translation agency's developer wants Claude to operate subtitle software on the agency's own infrastructure and needs a list of what to replace. The sample is the reference implementation for the computer use tool, `computer-use-demo` in the `anthropics/claude-quickstarts` GitHub repository. It contains every component needed and is intended as a starting point.

A self-built environment has four parts:

1. A virtual machine or container suitable for computer use, where the subtitle software runs.
2. Code that carries out the tool's actions, such as `screenshot`, `left_click` and `type`.
3. An agent loop that calls the Claude API and executes the returned `tool_use` blocks with that code.
4. An API or UI through which a project manager's input starts the loop.

The agency's application runs every action, and the tool isn't currently available in Claude Managed Agents.